**Q: Anthropic sends us Safety Cases, and right now someone has to remember to go look for them. Can our own tooling pick them up?**

Yes. The Safety Cases API lets your tools find each new Safety Case that Anthropic sends you, read the messages flagged in it, and submit your team's response, all over HTTP. It is in beta and is part of the Compliance API on Claude Platform.

The reason to automate is the clock. Once Anthropic sends a Safety Case, your team has 7 calendar days to notice it, investigate, and respond. A tool that lists new cases for you takes care of the noticing, which leaves more of those 7 days for the investigation and the reply.